A large number of documents is the case that one LlamaIndex notebook in the Claude Cookbooks addresses: its aim is to help a developer build an efficient RAG (retrieval-augmented generation) pipeline over that many documents. Among the cookbooks for Anthropic and the LlamaIndex data framework, kept in `third_party/LlamaIndex` within `anthropics/claude-cookbooks`, the one with this purpose is `Multi_Document_Agents.ipynb`.